**How much of our Slack spend is Claude acting on its own?**

*We use Claude in Slack, and I'd like to separate what people asked for from what ran unprompted.*

Group by `claude_tag_category`, which splits Claude Tag (Claude in Slack) spend on the Claude API's beta cost endpoint:

```http
GET /v1/organizations/analytics/cost?starting_at=2026-09-01T00:00:00Z&group_by[]=claude_tag_category
anthropic-beta: analytics-usage-cost-2026-08-24
```

- `engaged`: a person addressed Claude in a channel or thread.
- `proactive`: Claude responded without being addressed.
- `scheduled`: a scheduled routine ran.
- `monitoring`: Claude watched a channel that it was asked to monitor.
- `dm`: direct messages with Claude.

The field is populated only when it is in `group_by[]`, and it is null for usage that is not Claude Tag. New categories may be added over time, so handle unknown values.